**Q: When skill-creator is improving a skill over several rounds, is there one file that tells me which version is ahead? I'd guess it keeps that at the top of the workspace.**

Your guess is right. The skill-creator plugin, from Anthropic's `anthropics/claude-plugins-official` repository, tracks a skill's version progression in Improve mode in `history.json`, located at the workspace root. The file has four top-level fields:

- `started_at`: an ISO timestamp of when improvement started.
- `skill_name`: the name of the skill being improved.
- `current_best`: the version identifier of the best performer.
- `iterations`: an array with one record per version.

To see which version leads, read `current_best`. In the plugin's example file, the first three fields are:

```json
"started_at": "2026-01-15T10:30:00Z",
"skill_name": "pdf",
"current_best": "v2"
```